# Code review: a settings file for Claude Code agent teams

The author runs Claude Code on Linux, outside tmux and iTerm2. They want each teammate of the experimental agent teams feature in its own pane and want every teammate session on one model. Their `~/.claude/settings.json`:

```json
{
  "env": {
    "CLAUDE_CODE_EXPERIMENTAL_AGENT_TEAMS": "1",
    "CLAUDE_CODE_SUBAGENT_MODEL": "opus"
  },
  "teammateMode": "auto"
}
```

**Comment 1, `teammateMode`.** In your terminal, `"auto"` leaves teammates in-process. Install tmux, set the value to `"tmux"` and restart. The panes open in a separate tmux session, and you view them by running the command from the prompt's `View teammates` line in a second terminal. The same approach works on macOS and WSL.

**Comment 2, model.** `CLAUDE_CODE_SUBAGENT_MODEL` ranks third. A model named in the spawn prompt beats it, and so does the `model` in a subagent definition. To make it decide for every teammate, add `CLAUDE_CODE_SUBAGENT_MODEL_FORCE=1`, which needs Claude Code v2.1.257 or later and stops those two sources from applying. With the force variable on and `CLAUDE_CODE_SUBAGENT_MODEL` unset or `inherit`, teammates use the lead session's current model.

**Comment 3, your question about `teammateDefaultModel`.** Don't add it. It was removed in v2.1.234, and Claude Code ignores any leftover value. For a per-team choice without the force variable, name the model in your prompt.

Revised file:

```json
{
  "env": {
    "CLAUDE_CODE_EXPERIMENTAL_AGENT_TEAMS": "1",
    "CLAUDE_CODE_SUBAGENT_MODEL": "opus",
    "CLAUDE_CODE_SUBAGENT_MODEL_FORCE": "1"
  },
  "teammateMode": "tmux"
}
```